**I use the Code tab daily. Anything to prepare before importing my Claude Desktop export on the new workstation?**

Yes. A Claude Desktop on third-party (3P) export moves Code sessions and Code scheduled tasks, but you must copy their folders to the new device and trust them before you import. Files that you attached to Code sessions don't move, so attach them again on the new device. On Windows, check where your folders live: Code sessions and Code scheduled tasks whose folder is on a mapped network drive don't move with an export. For those, your administrator can copy your data to the new device instead.